Henrik manages an on-premises Kubernetes cluster for a manufacturing firm. A development team wants to deploy sandboxes next week and asks whether the existing node pools and networking are good enough as they stand.

The team plans to use cma-sandboxes, the Helm chart for the Kubernetes recipe in the anthropics/anthropic-cli repository. That chart expects the cluster to be ready beforehand and installs none of the following:

- Nodes that run gVisor.
- A RuntimeClass that names those nodes. This is required on any cluster other than EKS, so Henrik's cluster needs one.
- A CNI (the cluster's container networking plugin) that enforces NetworkPolicy.

The last item matters because the chart ships NetworkPolicies of its own, and it relies on the CNI to enforce them. Henrik should check all three before giving the go-ahead. The recipe's install guide says how to make each.